**Q: Can Claude Cowork cope with long jobs, or do I need to break everything into small pieces first?**

Long jobs are what it is designed for. Claude Cowork, the delegation mode in the Claude desktop app, is built for multi-step, longer-running work: tasks that reach across several tools, take a while to finish, and end in a real artifact such as a file. It handles that whole arc end-to-end. A task that begins with collecting details from email and a shared drive, continues through analysis, and ends in a written report can go to Cowork as a single request for the outcome.